A site reliability engineer wants to try one request from his terminal before he writes any real code. He needs to see what a role is allowed to do, and he isn't sure which address to call or how to prove who he is.

Anthropic's reference for the Compliance API's List Compliance Role Permissions endpoint gives a curl example that he can run once three shell variables are set:

```bash
curl https://api.anthropic.com/v1/compliance/organizations/$ORG_UUID/roles/$ROLE_ID/permissions \
    -H 'anthropic-version: 2026-10-21' \
    -H "Authorization: Bearer $ANTHROPIC_COMPLIANCE_API_KEY"
```

`$ORG_UUID` and `$ROLE_ID` fill in the organization and the role in the URL on `api.anthropic.com`. The example sends two headers. One is `anthropic-version`, set to `2026-10-21`. The other is `Authorization`, which carries the word `Bearer` followed by the key stored in `$ANTHROPIC_COMPLIANCE_API_KEY`.